Trail reports pour into a hiking-map startup faster than its two developers can merge them, so they plan to hand the work to a long-running agent. Before writing code, they need to know where it can run and what marks their requests as using the feature.

Claude Managed Agents is in beta, and its beta header is:

```
managed-agents-2026-04-01
```

It is offered on four platforms, with beta status on each:

- Claude API
- Amazon Bedrock
- Claude Platform on AWS
- Claude Models on Google Cloud (Anthropic managed)

Amazon Bedrock and Claude Platform on AWS are separate entries in that list, so a team already on AWS should be clear about which one it means. The hiking-map developers can pick any of the four for their trail-report agent.